Capping Zoom raw video rendering at a target such as 30 frames per second can be done by dropping frames that come too early. Each time `onRawDataFrameReceived` fires, the elapsed milliseconds since the last rendered frame, measured with `std::chrono::steady_clock`, are compared with `1000 / target_fps_`, and the callback returns without drawing if too little time has passed. The Zoom plugin's guide for the Linux Video SDK names this example class `ThrottledRenderer` and sets `target_fps_` to 30.

```cpp
if (elapsed.count() < (1000 / target_fps_)) {
    return;  // Skip frame
}
last_frame_ = now;
RenderFrame(data);
```